**Dispatching a session in agent view**

Dispatching is how you start work from agent view, the Claude Code research preview screen opened with `claude agents`. Type a prompt that describes a task and press `Enter`. A new background session begins on that task and appears as a row that shows whether it's working, waiting on you, or done. The session uses the model shown in the agent view header. The permission mode it starts in depends on how you opened agent view.